**Forum thread: "Should I strip old reminder messages out of my Claude conversation?"**

**Question.** My Python agent on the Claude API appends a system message whenever Claude goes quiet, using the beta `mid-conversation-system-clear-at-2026-08-21`. After a long task several of them sit in `messages`. Do I need to remove them so they stop applying? And how many is too many?

**Accepted answer.** Leave them where they are. A system entry with `"clear_at": "next_user_message"` is turn-scoped, which means its instruction lasts only until the next user message. Keeping each one in the list is what lets the prompt cache continue to match and keeps the thinking blocks that come after it valid.

This is the message in Anthropic's example, including the sample wording:

```python
{
    "role": "system",
    "content": (
        "The user hasn't heard from you in a while: "
        "say in a few words what you're doing, then continue."
    ),
    "clear_at": "next_user_message",
}
```

The text requests a brief status and then sends Claude back to work.

Control the quantity at the sending side. Anthropic's loop uses `QUIET_LIMIT = 5` and `MAX_REMINDERS = 3`. After each step, `if spoke: quiet_steps = reminders = 0`, where `spoke` means that the user saw some output, and otherwise `quiet_steps += 1`. The reminder is appended `if quiet_steps >= QUIET_LIMIT and reminders < MAX_REMINDERS`, followed by `quiet_steps = 0` and `reminders += 1`. With unbroken silence, reminders go out after the fifth, tenth and fifteenth silent steps, and then they stop.

Don't raise that cap much. Stop at two or three when the turn remains silent, because Claude Sonnet 5.5 can take text that frequently follows tool results for a prompt injection.